**Routing when the tunnel's base domain is left blank**

A proxy that has not been given its base domain has no suffix to strip, so each route key must spell out the exact full hostname:

```yaml
routes:
  wiki.<tunnel-domain>: http://10.0.0.30:9000
```

The entries form a flat string map (`map[string]string`) and never a list. Shortening the key to `wiki` is possible in MCP tunnels on Claude Platform (research preview) only after the tunnel's assigned base domain is set in `tunnel_domain`.